Neither zero data retention nor HIPAA eligibility covers programmatic tool calling, the feature in which Claude runs your tools from code inside a sandboxed container whose data is kept for up to 30 days. To see which Claude Platform requests these terms govern, look at the endpoint and the tool: they apply to Messages API calls to `/v1/messages` with the `code_execution` tool.